**How admins learn about spend limit requests**

No email arrives when a user of a Claude apps gateway clicks **Request more** in Claude Desktop to ask for a higher limit. Admins, meaning members of the gateway's `admin_groups`, find out from a count of open requests in the app's account menu. They can dismiss a request, or raise either the user's limit or the group's budget, on the page that the count sits beside: **Apps gateway admin**.